Four roles are available for a service account that is being added to a workspace through the Claude API: `"workspace_user"`, `"workspace_restricted_developer"`, `"workspace_developer"` and `"workspace_admin"`. A request to `POST /v1/organizations/workspaces/{workspace_id}/service_accounts` picks one of these strings and sends it in the body as `workspace_role`. In the API, the type made up of these four values is called `NoBillingWorkspaceRole`.